**Back-of-envelope: what inlined transcripts do to a hillclimb page**

A hillclimb in the Claude API eval workflow runs an eval set repeatedly, with one round per proposed change and often several repetitions (reps) of each case. An extra results page, meaning a static HTML file built in addition to `report.html`, summarizes those runs. A short calculation shows why it links to bulky material instead of containing it.

Take a hypothetical run with 60 cases, 3 reps and 5 rounds. Anything produced once per attempt appears cases x reps x rounds times:

60 x 3 x 5 = 900 copies

If each transcript were 20 KB, inlining them would add about 18 MB, and tool results and large artifacts multiply in the same way. These items therefore stay on disk, and each cell on the page links to its trace file where one exists.

Compare the material that grows only with the number of rounds. Every round shows its diff and the first line of `change.md`, the file that describes that round's change. Five rounds yield five lines and five diffs, which appear directly on the page.

One kind of per-case content is shown inline: the artifact that the grade depends on. That allowance stops at the test split. A test-split artifact, transcript or judge explanation is only ever a link to its file, never a quotation or an embed, however small it is, and the session proposing changes does not open it. A side-by-side transcript view is an extra, built when the user asks for one.